A truck driver in Ohio has spent a week exchanging messages with someone selling Anthropic shares, and he now suspects that the whole thing is a con. He has no idea who handles this sort of complaint.

Anthropic suggests several routes for people who believe they have been targeted by a stock scam. They can consider contacting local law enforcement or their securities regulator. In the United States, they can report suspected fraud to the Securities and Exchange Commission (SEC) or review investor alerts on Investor.gov. They should also consult a qualified financial advisor or attorney before making any investment decision. Since the driver is in the United States, the SEC report and Investor.gov are open to him. Someone in another country would consider local law enforcement or their own securities regulator.